One user turn in Claude for Excel, PowerPoint, Word, or Outlook yields up to six kinds of OpenTelemetry span. A tool's span, `agent.tool_execution`, has two possible parents: `agent.stream`, or the root span if the model call was already over when the tool began. Both `agent.stream` and `agent.compaction` hang from the root. The list also includes `agent.subagent_stream` and `file.upload`. The root of this Claude for M365 tree is named `agent.query`.